**I'm the admin for our Claude Desktop rollout on Bedrock Mantle. How can I tell ahead of time whether Auto mode will survive the February 2027 change?**

Test whether your provider reviews Claude's actions, and do it before Claude Code's built-in safety check ends on February 16, 2027. Follow the procedure "Test Auto mode checks on one device," beginning at the step **Start a Code session in Auto mode**. Repeat it for each model that your users can select.

A model passes when the diagnostic report shows a `verdict` line and doesn't show a `no_verdict` line; both conditions must hold. Skip any instruction about the **Server-side Auto mode checks** setting, because it has no effect with Amazon Bedrock Mantle. You also need Claude Desktop 19.9903.1 or later on every device before the check ends.